Links, textboxes, and buttons can be described to Claude as lines of text, each ending in a bracketed reference. A documentation page might yield `link "Getting started" [ref_2]`, `textbox "Search docs" [ref_3]`, and `button "Search" [ref_4]`. Your application's executor, which drives the browser and produces tool results, returns this listing with every element tagged. It is the response to the browser use tool's `read_page` member, called for instance with `{"filter": "interactive"}`.